**Q: I always figured caching on the Claude API shaved off a few percent at best. Is it really worth setting up for an agent?**

One measured example shows a far larger effect. Prompt caching reuses tokens on subsequent turns instead of reprocessing them. The Claude Cookbook notebook "Cost Optimization on the Claude API" (August 9, 2026) ran its insurance-claims agent on Opus at high effort both ways. Uncached, it cost $0.2906 per task, or $2,906 per 10,000 tasks. Cached, two trials cost $0.1498 and $0.1512 per task, or $1,498 and $1,512 per 10,000.

Cost roughly halved with the model and effort unchanged, and both cached trials still passed 10 of 10 eval claims. These figures come from one saved run of one workload, and agent loops are nondeterministic.